# A Guideline Request in Sequence

This timeline follows several stages of the guideline-generation skill, part of Tribe AI's Brand Voice plugin for Claude Cowork.

**The request arrives.** Phrases such as "create a style guide", "extract brand voice" or "create guidelines from calls" are meant to trigger the skill. So are uploads of brand documents, transcripts or meeting recordings for brand analysis, and a wish to turn a discovery report into actionable guidelines.

**Materials are located.** Should the user have supplied nothing, Claude is told to look for a discovery report from a previous `/brand-voice:discover-brand` run, to check `.claude/brand-voice.local.md` for known brand material locations, and to suggest running `/brand-voice:discover-brand` first.

**Findings are merged.** After processing, everything goes into a unified document based on `references/guideline-template.md`. Its key parts include a "We Are / We Are Not" table of attributes and counters, Voice Constants vs. Tone Flexes, and a Tone-by-Context Matrix.

**Ambiguities become questions.** Anything unresolvable is written up as an open question covering what was found, what the agent recommends and why, and what the user needs to decide or confirm. High Priority questions are those that block completion of the guidelines. A recommendation is always required, so ambiguity becomes "confirm or override".

**The draft is checked.** Before presentation, the quality-assurance agent defined in `agents/quality-assurance.md` verifies that all major sections are populated, with Brand Personality and Content Examples included if sources support them. It requires at least 3 evidenced voice attributes, 4+ table rows and at least 3 tone contexts. It also confirms confidence scores per section, source attribution for all extracted elements, no exposed PII, and recommendations on open questions.